The `Access` group on the Slack page's `Advanced` tab is part of the admin settings for Claude Tag, Claude working in a team's Slack channels. The Slack page is the organization-wide root of those settings. The group has a `Who can tag Claude` row, and clicking its `Edit` takes the admin to the setting of that name on the main Claude Tag page, which decides who may use Claude Tag. When the Claude organization sits under a parent enterprise organization, the group additionally offers `Restrict to your verified domains`.